The beta header `managed-agents-2026-04-01` covers skills in Claude Managed Agents, the reusable, filesystem-based resources that give an agent domain-specific expertise. The feature has beta status on each of its four supported platforms: the Claude API, Amazon Bedrock, Claude Platform on AWS, and Claude Models on Google Cloud (Anthropic managed).